`supplier-quote-request` is the final step of Chain 5 in the Claude for Manufacturing plugin, the sequence named "supplier-caused escape to alternate source." It is triggered by the `root-cause-capa` skill, so that a quality finding starts a sourcing action. The skill has a second entry point: a quote that needs an outside process or a bought-in item priced. In that case the awarded bid returns to the `quote-build` skill.